A single check of the environment lets Python code obtain a Microsoft Entra token on any Azure managed identity platform before calling Claude: use `IDENTITY_ENDPOINT` if present, else IMDS.

```python
import os

import requests


def fetch_entra_token() -> str:
    if endpoint := os.environ.get("IDENTITY_ENDPOINT"):
        response = requests.get(
            endpoint,
            headers={"X-IDENTITY-HEADER": os.environ["IDENTITY_HEADER"]},
            params={"api-version": "2019-08-01", "resource": "api://<APP_ID>"},
            timeout=5,
        )
    else:
        response = requests.get(
            "http://169.254.169.254/metadata/identity/oauth2/token",
            headers={"Metadata": "true"},
            params={"api-version": "2018-02-01", "resource": "api://<APP_ID>"},
            timeout=5,
        )
    response.raise_for_status()
    return response.json()["access_token"]
```

`raise_for_status()` runs before the JSON body is read. The Anthropic Python SDK receives this function, without parentheses, as the `identity_token_provider` argument of `WorkloadIdentityCredentials`.